Kwame seeds a test booking through an MCP tool and then runs a follow-up script, and he wants the second step skipped when the tool reports failure. He was about to parse the output by hand, but the MCP Inspector CLI's exit status already covers it:

```bash
mcp-inspector --cli node build/index.js --method tools/call \
  --tool-name create_booking --tool-arg guest=test && ./next-step.sh
```

A `tools/call` that returns `isError: true` still prints its payload, yet exits `5`, and the `&&` chain stops there.

Exit `5` means the server said no. The `code` in the JSON error line on stderr gives the reason: `tool_is_error` for a result with `isError: true`, `tool_not_found` when the tool wasn't found, or `server_error` for a JSON-RPC error such as an unknown prompt or a method the server lacks.